**Checking that a Claude model is enabled and available**

Two conditions need checking for a model that Claude Code can't find on the Google managed service: it has been enabled in the Google Cloud console's Model Garden, and it is offered in the location you chose. When that location is `global`, the model must support global endpoints, which Model Garden shows under "Supported features". These are the checks to run when Claude Code returns a 404 error reading "model not found".